Part 2 of the Claude for Manufacturing onboarding time interview defines shifts and days through four questions per site. It asks for the shift pattern (two 8s, three 8s, two 12s, 4-on-4-off or something else) with actual clock start times and not just the count, when the production day starts, which day a shift crossing midnight belongs to, and what counts as planned production time. At a plant with more than one site, each site is asked separately and answers are not carried over silently. `config-profile.md` explains the inheritance rule.